Claude's thinking context and caching behavior has stable status and is eligible for ZDR (zero data retention), with restrictions that apply to Covered Models. It is stable on the Claude API, Amazon Bedrock, Amazon Bedrock (bedrock-runtime), Claude Platform on AWS, Claude Models on Google Cloud (Anthropic managed), Claude Models on Google Cloud (Google managed) and Microsoft Foundry. The behavior covers which earlier thinking blocks each model keeps, how thinking counts against the context window, and what invalidates the prompt cache.